A release manager, Fatima, needs Claude Code to finish a dependency upgrade before a morning deadline, and an interruption would cost her the release slot. She planned to run it on the team's remote server and check beforehand how many hours of login remained.

That check isn't possible in a Claude Desktop SSH session, the kind of session where Claude Code runs on a remote machine reached from Desktop. With a Claude account, Desktop signs Claude Code in on that machine, and the task waits or stops when the sign-in expires. Desktop gives no indication of how much time the sign-in has left. It also doesn't reveal whether she has the longer sign-in, of up to 30 days, that some plans and organizations get.

Because her task must not stop, Fatima should start a cloud session for it instead of an SSH session.